Someone building a code-review bot in Rust has a name, a model, a system prompt and a set of tools in mind, but is unsure in what order to chain them when creating the reusable agent.

With Managed Agents (beta) in the Anthropic Rust SDK, `AgentCreateParams` is assembled in two stages. In this pattern `name` and `model` are set on the builder before `.build()`, and `.system(...)` and `.add_tool(...)` are chained after it.

```rust
use anthropic::types::beta::agents::{
    AgentCreateParams, BetaManagedAgentsAgentToolset20260401Params,
};

let toolset = BetaManagedAgentsAgentToolset20260401Params::new();
let params = AgentCreateParams::builder()
    .name("Coding Assistant")
    .model("claude-opus-5-6")
    .build()
    .system("You are a helpful coding assistant.")
    .add_tool(toolset);
let agent_id = client.beta().agents().create(params).await?.id;
```

The `toolset` value is the agent toolset, the bundle of tools that includes web fetch and web search. The call creates an agent on `claude-opus-5-6` and yields its ID, which the bot stores because agents are persistent.